**Okay, a teammate set up a vault with our MCP credentials. Does it attach to the agent or to the session in Claude Managed Agents?**

It attaches to the session. The agent only declares its MCP servers in `mcp_servers`, with no authentication. Credentials are supplied at session creation, through the `vault_ids` parameter of `client.beta.sessions.create` in the Anthropic Python SDK (beta):

```python
session = client.beta.sessions.create(
    agent=agent.id,
    environment_id=environment.id,
    async_tools={"type": "enabled"},
    vault_ids=[vault.id],
)
```

In this code, `vault` is the vault that contains credentials for the agent's MCP server URLs, and `agent` and `environment` already exist. Because `vault_ids` is a list, one session can attach a single vault or several.